Before launch, QA tester Svetlana wants to walk through what customers of her company's contract-summary app will see when they agree to pay Anthropic for their own Claude usage. She clicks the app's link button and tries to connect her employer's Claude Console organization, the one in which the OAuth app was created. It doesn't work.

With linked billing, which is in beta, an app can't be linked to the Console organization that owns it. To test as a customer would, Svetlana needs a second Console organization that is eligible to link. That means one billed directly by Anthropic, not one that pays through the AWS, Google Cloud, or Azure marketplace. While the app is in testing, she also has to be among the listed test users (up to 10) and set a monthly limit of $50 or less.